A finance lecturer named Tobias is preparing a class on how digital currency markets work. Before he recommends an add-on for Claude to his students, he wants to know exactly which operations it offers.

The Crypto.com plugin in the Claude marketplace answers this on its listing page, claude.com/marketplace/plugins/crypto-com, under the heading "Tools". Nine tools are named there:

- get_trades
- get_mark_price
- get_instruments
- get_instrument
- get_index_price
- Get_candlestick
- Get_tickers
- Get_ticker
- Get_book

Tobias copies the names into his handout as they are printed. The first five begin with a lowercase "get", and the last four begin with a capital "Get". He also notes two pairs that differ only by a final "s": get_instruments and get_instrument, and Get_tickers and Get_ticker. The listing describes the plugin as providing real-time price quotes, order books, conversions, candlestick charts and more for cryptocurrency tokens from Crypto.com.